Clio is a system that Anthropic uses for aggregated, privacy-preserving analysis of data. Its job is to show Anthropic the important trends and behaviors in how the company's products are used, and to do so without compromising the privacy of individuals or the confidentiality of customers. Anthropic also operates a different version of Clio to improve its safety systems, and results from that version can be linked back to individual accounts.